**Q: Does the agent in Anthropic's re:Invent 2025 coding demo start from a blank folder, and where does it learn what to build?**

In the archived riv2025-long-horizon-coding-agent-demo repository, the agent has both a starting project and a written specification. The first is called the "scaffold template" and lives in `frontend-scaffold-template/`. It is a pre-configured React+Vite project that the agent copies as a starting point. The second is called the "build plan" and lives at `prompts/canopy/BUILD_PLAN.md`. It is the full specification that the agent reads and implements, and it describes Canopy, the app that the agent builds in this demo.